During code review of an astronomy club's stargazing helper, a volunteer spots one new argument in the Python call to Claude. Nothing in the observing guide or the user's message has been marked for reuse, so she asks how the API can know which part to store.

The argument is `cache_control={"type": "ephemeral"}`, placed at the top level of `client.messages.create`. It switches on automatic prompt caching, the recommended form in the Claude API. The developer marks nothing: the block that gets cached is the last cacheable block in that request, and it is selected automatically.

```python
response = client.messages.create(
    model="claude-opus-5-6",
    max_tokens=16000,
    cache_control={"type": "ephemeral"},  # auto-caches the last cacheable block
    system=observing_guide,
    messages=[{"role": "user", "content": "What is visible in October?"}],
)
```

Caching remains a prefix match, so any byte changed in the earlier part of the request invalidates everything after it.